**How to install the TypeScript Claude Agent SDK and report a problem**

These steps take a TypeScript developer from a project without the Claude Agent SDK to an installed package, and show where problems go afterward.

**1. Confirm the Node.js version.** The TypeScript Claude Agent SDK lists Node.js 18+ as its Node.js version. Make sure the machine has Node.js 18 or a later release before installing.

**2. Install the package from npm.** Anthropic publishes the SDK under the name `@anthropic-ai/claude-agent-sdk`. Run this command in the project:

```sh
npm install @anthropic-ai/claude-agent-sdk
```

**3. File bugs on GitHub.** When the TypeScript SDK misbehaves, open a GitHub issue in the `anthropics/claude-agent-sdk-typescript` repository, at https://github.com/anthropics/claude-agent-sdk-typescript/issues. Feature requests go to the same place, so a missing capability and a defect are both raised as issues there.

**4. Know what feedback Anthropic collects.** Using the Claude Agent SDK means that Anthropic collects feedback. That feedback includes three kinds of data:

- usage data, for example whether code was accepted or rejected;
- the conversation data associated with it;
- user feedback submitted through the `/bug` command.

The `/bug` command matters here because what a user submits with it becomes part of the feedback that Anthropic collects. Anthropic's data usage policies, at https://docs.anthropic.com/en/docs/claude-code/data-usage, explain how the data is used.